# One feature, one API: why titles live in the `thinking` field

Claude Platform lets a developer reach Claude through the Messages API or through Managed Agents, and thinking titles exist in only the first of the two. A thinking title is a one-line status message, such as "Outlining the bulk copy and change capture step.", that streams during Claude's reasoning so an interface can show progress.

The reason for the split is where the setting is stored. Titles are a value of `display`, which sits inside the `thinking` field of a Messages API request:

```json
{"type": "adaptive", "display": "titles"}
```

A Managed Agents agent has no `thinking` field. With no such field there is no display setting, and so nowhere to write `"titles"`. Progress of an agent is followed through session events instead.

On the Messages API, three conditions produce titles together:

1. The request is streamed.
2. `thinking.display` is `"titles"`.
3. The request carries the beta header `thinking-display-titles-2026-12-01`.

Leaving out the first condition and leaving out the third have different results. A request that does not stream cannot get titles, and the API handles `"titles"` as if it were `"omitted"`. A request that asks for `"titles"` without the header fails with a 400 error.

The header is the only beta header the feature requires. Like other beta headers, it grants access to experimental features and new model capabilities ahead of their arrival in the standard API, and it has to be sent with each request.

This arrangement holds across platforms. Wherever thinking titles are offered, their status is beta, and the Messages API is the sole API that supports them. Switching cloud platforms therefore neither removes the beta label nor adds support for Managed Agents.